The `request` file is the request hook of Claude Code's self-hosted Agent Proxy, and the proxy runs it on each request the hook covers. For that reason, install a new or changed hook somewhere the running proxy doesn't use yet. That place is either a new root-owned hooks folder or, in Kubernetes, a new ConfigMap.